Two harvest forecasts that Claude built for an orchard group's planner sit in the same assistant message, yet their IDs look different: one begins `claude_gen_file_`, the other `claude_file_`. The developer syncing them to a farm management app wonders whether they need different download calls.

They don't. Both appear in `generated_files`, the array of files that Claude created through tool use, and the Compliance API's two generated-file endpoints, Download a Claude-generated file and Get generated-file metadata, accept every ID in that array. For downloads and metadata, IDs are opaque strings, and the array decides the path:

```
/v1/compliance/apps/chats/generated-files/{id}/content   for IDs from generated_files
/v1/compliance/apps/chats/files/{id}/content             for IDs from files
```

Both forecasts use the first path. The calls require a Claude Enterprise organization and a Compliance Access Key with `read:compliance_user_data`.